**Async tools on a message thread**

Async tools are only partly supported on message threads, the beta Claude Messages API feature that stores a conversation on the server. The risk is on continue requests, which send just the messages since the previous response. If one carries a `tool_result` block with `status: "running"`, or a later block for a call that had such a result, the API can return a 404 error. This happens in some cases rather than in all of them.